The Claude Tag reply saying that it needs Claude Opus 5 to use your personal connectors has a two-step fix. Claude Tag is Claude working in Slack, and personal connectors are those on your own claude.ai account. First, ask your admin, the person who manages your organization's Claude account at claude.ai, to turn Claude Opus 5 back on for the organization. Second, ask Claude again in the thread. Turning Claude Opus 5 on doesn't switch the thread to it; the thread stays on the model it was already using.